**Q: Is there some way to see which of our developers' Claude Code installs have picked up the settings I saved in the Enterprise Admin Console?**

A: Yes. In **Organization settings**, under **Desktop 3P**, open the **Telemetry & updates** page and turn on the **Report desktop usage to this organization** switch. While it's on, the console shows Claude Code settings downloads on the Claude Code page and in the Team table on the Desktop usage page.

The switch does more than report downloads. It also makes users' Claude Desktop apps report session, token, and estimated-cost counts to Anthropic. A download also shows only that Claude Code received your settings.